Kindora, a funder prospecting platform for nonprofits built with Claude, launched its beta in August 2025. Fifty nonprofits signed up in the first week, and 200 had joined by the time the beta period ended that fall. Anthropic's case study reported 328 nonprofits on the platform within months of the beta launch. It also reported that monthly signups roughly doubled from January through March 2026.